Which comes first in Claude Managed Agents, the session or the agent? The agent does. Settings such as `model`, `system` and `tools` are set on the agent object, and a session points to an existing agent through its `agent` argument. Until the agent has been created, there is no ID for the session to reference. A PHP developer who provisions in code always begins with `$client->beta->agents->create()`, keeps the returned ID, and only then creates sessions.